**Q: My Claude Code plugin's slash command keeps stopping to ask permission for tools. Can I approve some in advance?**

You can, with the `allowed-tools` field in the command's frontmatter (the YAML block at the top of the command file). The example-plugin in anthropics/claude-plugins-official describes it as the list of tools pre-approved for that command, and says it reduces permission prompts. The stated effect is fewer prompts, and the approval is described as applying to that particular command. In the plugin's `commands/example-command.md`, four tools are pre-approved: Read, Glob, Grep and Bash.

```yaml
allowed-tools: [Read, Glob, Grep, Bash]
```